**Reminders that are added and never taken back**

A short-lived instruction can reach Claude without touching earlier turns of a Claude API conversation. With the beta, append a system message carrying `clear_at: "next_user_message"` after the tool results; without it, put a text block after the `tool_result` blocks. Leave all earlier copies in the history either way, and on Claude Sonnet 5.5 avoid sending one after every tool result. Inject-then-strip helpers, and blocks added to a turn retroactively, break preserved thinking and are reported as `reminder_stripped`, `history_block_stripped` or `block_inserted`.